**Getting a cost figure for my own legal documents**

*Can I just take Anthropic's published estimate for summarizing subleases with Claude Opus 5.5 or Claude Haiku 5.5 and call that my budget? I'm new to this and would rather not do my own math.*

Your bill might not match it. Summary output length changes from one document to another, and even between runs, so a published estimate is only a starting point. Producing your own number takes three steps:

1. Summarize a few of your real documents with the model you plan to use.
2. For each response, multiply its token counts by that model's rates.
3. Average those costs and scale the average to the number of documents you have.

On Claude Opus 5.5, for example, the rates for step 2 are $4.00 USD per million input tokens and $20.00 USD per million output tokens.